**Acceptance check: confirming a Claude API key is served at Priority Tier**

After moving a service onto a Priority Tier commitment, a team with a Claude Console organization can verify the change with the Usage and Cost Analytics API (beta).

**Step 1: collect the IDs.** Get the `wrkspc_...` and `apikey_...` values from the Claude Console, or call List Workspaces and List API Keys.

**Step 2: choose the week.** Timestamps use RFC 3339 with a UTC offset. The start is included and the end is not, so the range below covers September 1 through September 7. The start can't precede January 1, 2026, and it also can't lie more than 456 days back.

**Step 3: split tokens by tier with the Python SDK.**

```python
import anthropic

client = anthropic.Anthropic()

rows = client.beta.organization.analytics.usage.list(
    starting_at="2026-09-01T00:00:00Z",
    ending_at="2026-09-08T00:00:00Z",
    workspace_ids=["wrkspc_01JwQvzr7rXLA5AGx3HKfFUJ"],
    api_key_ids=["apikey_01Rj2N8SVvo6BePZj99NhmiT"],
    group_by=["service_tier"],
)

for row in rows:
    print(f"{row.group.service_tier}: {row.usage.total_tokens}")
```

Each tier gets one row for the entire week.

**Pass condition.** A row with `service_tier` equal to `"priority"` shows tokens. Those are the requests the commitment covered.

**Expected side observations.**

- On `GET /v1/organizations/analytics/cost`, those covered requests contribute zero token cost to `amount` and to `list_amount`, so neither field measures priority volume.
- Some cost may remain. Web search on covered requests is billed at the standard rate, and requests beyond committed capacity are served and priced at the standard tier.
- The commitment fee is billed separately and won't appear in the cost data.